**Zoho Sprints MCP connector: tool list**

The Zoho Sprints MCP connector, listed in the Claude marketplace on claude.com for managing agile projects, sprints and work items in natural language, provides four tools. Its listing gives them under the heading "Tools":

- `ZohoMCP_executeTool`
- `ZohoMCP_getFeatures`
- `ZohoMCP_getSchema`
- `ZohoMCP_listTools`

Every name starts with the prefix `ZohoMCP_`. The listing shows the names only and does not describe the parameters or behavior of the individual tools.